Titles, paragraphs, tables, lists and images are the structured elements that a document can be broken into, with layout and page metadata accompanying them. Breaking a document up this way is called partitioning, and it is one step in the configurable pipeline of Unstructured Transform, the document-processing plugin listed in the Claude marketplace on claude.com.